**Q: My wallet CSV has headers like "Identifier" and "Platform" instead of "address" and "network". The TRES upload skill should still read it, shouldn't it?**

It should. For file uploads, the tres-wallets-upload skill in the TRES Finance plugin for Claude Code expects the columns `name`, `address` (or `identifier`) and `network` (or `platform`), with `tags` and `description` optional. It tells Claude to normalise header names by ignoring case, stripping spaces and accepting aliases, so capitalised "Identifier" and "Platform" fit. The skill has Claude read the CSV or Excel file with pandas or openpyxl from `/mnt/user-data/uploads/`, parse it into a list of wallet dicts, and then continue to Step OC-3, where the platform list is fetched.